# Briefing: Teacher Notes in a k12-check-for-understanding Math Check

**Subject.** In Anthropic's GitHub repository anthropics/k12-teacher-skills, the `k12-check-for-understanding` skill has Claude write a formative check of 1–3 items for a math standard. The file `references/math.md` holds the complete instructions for that build, which is SKILL.md Step 4. Those instructions require three kinds of teacher-facing notes for every item.

**What each response reveals.** A multiple-choice item gets one row per choice, and a constructed-response item gets its expected response types. Each entry describes observable behaviour, meaning what the student writes, draws or circles, and avoids inferential labels. The skill calls "Adds the denominators as well as the numerators" usable and rejects "doesn't understand fraction addition."

**The next step.** Claude first names the kind of step. A *prerequisite gap* means prior-grade content is not yet secure, while an *on-grade confusion* concerns the standard's own demand. The step is then made concrete from the retrieved guidance as a specific sub-skill, representation or task type. Any prerequisite-gap row routes to a named prior standard code and never to "review earlier work."

**What to look for across responses.** Two or three sentences help the teacher read the class as a whole. They address whether a shared pattern points to one prior-grade gap that several students can all be routed to, or whether the responses show scattered on-grade confusions that each need different handling.

**Built-in test.** The skill states the failure condition directly: "If two rows route alike, the data isn't working."